Effort, in the Claude API, sets how many tokens Claude spends on a whole response. That scope is wider than thinking, which is only the work Claude does before it answers. The two are linked, because the token spending that effort governs includes how often Claude thinks and how deeply. Thinking names an activity, while effort is a setting that covers the response from start to finish.